**`--dangerously-skip-permissions` and protected paths**

The Claude Code flag `--dangerously-skip-permissions` bypasses permission prompts, and two releases widened what it covers. Version 2.1.121 (April 28, 2026) stopped it from prompting for writes to `.claude/skills/`, `.claude/agents/` and `.claude/commands/`. Version 2.1.126 (May 1, 2026) extended the bypass to writes to `.claude/`, `.git/`, `.vscode/`, shell config files and other paths that had been protected. One exception was kept in 2.1.126 as a safety net: catastrophic removal commands still prompted.

```
claude --dangerously-skip-permissions
```